Five fields identify every lesson built with the `k12-lesson-plan-creation` skill from anthropics/k12-teacher-skills: `grade`, `subject`, `duration`, `standard_code` and `standard_text`. Three more, `curriculum`, `prerequisite_standard` and `smps[]`, are added when applicable. Alongside them sit keys that the author names, such as `p1` for a problem, each holding one of four kinds of value: a string, one block, a list of blocks, or a faceted object shaped `{teacher: …, student: …, stimulus: [blocks]}`. All of this lives in the `shared` block of the skill's `lesson.json` file.